**Adding someone to a workspace in the Claude API uses the same URL as listing the members, just with POST. Is that right?**

Yes. Create Workspace Member and List Workspace Members share one path in the Claude API, and the HTTP method decides which operation runs. Create Workspace Member is called like this:

```
POST /v1/organizations/workspaces/{workspace_id}/members
```

List Workspace Members sends GET to that same path:

```
GET /v1/organizations/workspaces/{workspace_id}/members
```

In both requests, `{workspace_id}` is the ID of the Workspace, and no user ID appears in the path. A POST to the longer path that ends in `/members/{user_id}` is a separate operation, Update Workspace Member.